A platform architect is waiting on a proposal to the Model Context Protocol (MCP) that affects her team's roadmap. She wants to know how often the people who steer the project sit down to discuss such things, and whether she can see what they said.

That discussion happens in the Core Maintainer meetings. The Core Maintainers, who drive MCP's overall direction, meet every two weeks to talk through proposals and the project in general. Notes on proposals should be made public, so she can expect to follow the reasoning without being in the room.

Separately from that two-week rhythm, the Core Maintainer group strives to meet in person every 3 to 6 months. The in-person gatherings are an aim the group works toward rather than a fixed schedule.